**The mabl plugin in the Claude marketplace**

Among the plugins in the Claude marketplace on claude.com is mabl, whose listing carries the summary line "Author, run, edit, and analyze end-to-end tests" and an "Add to Claude" link. The plugin is the MCP server for mabl, and it offers a set of named tools for working with mabl tests.

The listing defines mabl itself as "the test automation harness that closes the loop between application change and verified behavior." That description joins two things: a change made to an application, and a check confirming how the application behaves. In the listing's account, mabl is what connects the first to the second.

Two kinds of actors are named as users of the server: people and their coding agents. According to the listing, both can author, coordinate, execute, and maintain automated end-to-end test suites through the mabl MCP server. They can also analyze failures and generate custom reporting. The listing attaches one qualifier to these activities, which is that they take place "with all evidence retained for auditability."

From those capabilities the listing draws a claim about outcomes. It says that the mabl MCP server lets teams "move at the speed of agentic development without giving up the quality, compliance, and control that business-critical applications require." That sentence is the listing's own claim about the product, and it presents speed as compatible with three requirements: quality, compliance, and control.